**Q: Some of my eval questions ask about library versions and prices. How could the answer key itself cause wrong scores?**

By going out of date. The "staleness" check in the eval-audit-and-sweep audit checklist, from Anthropic's "Picking the Right Model" workshop, applies to tasks that reference live facts: prices, dates, API responses, current events and library versions. For those tasks, Claude checks when the golden answers, the expected answers that outputs are scored against, were last verified. Correct answers drift, so a model that gives the currently correct answer will be marked wrong against a stale key.